To send a first Python request on behalf of a newly onboarded Enterprise Frontier Safeguards (EFS) end customer, a platform needs the customer's user profile ID (`uprof_...`) and Amazon Bedrock project ID (`proj_...`). The profile ID travels as the `user_profile_id` argument, and the project ID travels in the `X-Amzn-Bedrock-ProjectIdentifier` header. This example asks `us.anthropic.claude-fable-5-2` a question for a project in `us-east-1`, using the Anthropic SDK's `AnthropicBedrock` client:

```python
from anthropic import AnthropicBedrock

client = AnthropicBedrock(aws_region="us-east-1")

message = client.messages.create(
    model="us.anthropic.claude-fable-5-2",
    max_tokens=128,
    messages=[{"role": "user", "content": "Name three prime numbers."}],
    user_profile_id="uprof_011CZkZCu8hGbp5mYRQgUmz9",
    extra_headers={"X-Amzn-Bedrock-ProjectIdentifier": "proj_abc123def456"},
)

print(message.content)
```